A veterinary-records startup offers each new clinic a free first week of Claude-written visit summaries, though the clinic has already connected its own Claude organization to cover later usage. The developer wants those trial calls on the startup's bill but still tallied per clinic.

Linked billing, part of the Claude Platform OAuth beta, lets the app's back end choose the payer on every Claude API request. To pay yourself, call as your operator service account and keep the clinic's user profile ID in the `anthropic-user-profile-id` header, so the request counts in that profile's usage. Then either omit `billing_policy` or send `{"type": "billing_policy", "bill_to": "self"}`.

One exception applies. Anthropic can limit an organization to billing customers, and for such an organization the Claude API refuses self-paid requests with `linked_billing_required`. That startup would have to bill the clinic instead.